# Design note: connecting a Claude agent to MCP servers

**Context.** Our agent on Claude Platform calls tools on three MCP servers: a remote issue tracker, an inventory server inside our private network, and a local server on a developer's machine.

**Remote issue tracker.** We use the MCP connector. It connects Claude to remote MCP servers and lets it call their tools, with no MCP client for us to operate.

**Inventory server.** MCP tunnels reach MCP servers that sit inside a private network. The connection is outbound-only, so we open no inbound ports.

**Local server.** Here we run our own MCP client. The client-side MCP helpers in the SDKs do the conversion between MCP types and Claude API types. The same helpers apply if we run a client to use MCP prompts or resources.

**Location settings.** How Claude reaches a tool server is one question, and where the platform processes and stores data is another. Data residency answers the second with two controls. Inference geo sets where model inference runs, while workspace geo sets where data is stored at rest. We record both in the deployment configuration notes.

**Observability.** OpenTelemetry tracing on Claude Platform covers Messages API requests, tool uses and Managed Agents sessions, and its spans come from two places:

| Kind | Emitted by | Destination | One span source per |
| :-- | :-- | :-- | :-- |
| API tracing | The Claude API | Our observability platform | Model request and tool use that the API runs |
| SDK tracing | The Anthropic SDK | Our application | Request it sends and tool that its tool runner runs |

We plan to collect both kinds.